One request is enough to read both a Claude workspace's own rate limits and those it takes from its organization. A proxy that loads limits at startup, for instance, can get the combined picture from the workspace list endpoint of the Rate Limits API (Admin API), `/v1/organizations/workspaces/{workspace_id}/rate_limits`. The switch is an optional boolean query parameter that is off unless supplied and that answers a non-boolean value with a 400 error. It is written `include_inherited=true`.